**Zoom's Four OAuth 2.0 Flows**

The Zoom plugin is a partner-built Claude plugin in the GitHub repository anthropics/knowledge-work-plugins that helps plan, build and debug Zoom integrations. Its OAuth flows guide states that Zoom supports four OAuth 2.0 flows: Server-to-Server (S2S) OAuth, User OAuth, Device Flow and Chatbot. Each flow is identified in token requests by its grant type, and each suits a different scenario.

S2S OAuth, with grant type `account_credentials`, serves backend automation on your own Zoom account. User OAuth, with grant type `authorization_code`, serves a SaaS app built for other Zoom users. Device Flow covers hardware that has no browser, such as a TV, a kiosk or an IoT device, and uses the longer grant type `urn:ietf:params:oauth:grant-type:device_code`. The Chatbot flow uses `client_credentials` and is for a Team Chat bot only.

The guide also sorts the four flows by whether a person takes part. In a two-legged flow no user is involved and the app acts on its own; S2S OAuth and Chatbot belong to this group. In a three-legged flow a user authorizes the app; User OAuth and Device Flow belong here.

Zoom splits its OAuth work across two endpoints, and the guide flags the split as something to remember:

- Authorization URL: `https://zoom.us/oauth/authorize`
- Token URL: `https://zoom.us/oauth/token`

The two addresses share the `https://zoom.us/oauth/` prefix and differ only in the final path segment.